**Q: How do I enable dynamic workflows on a Managed Agents agent, and how do I see what's happening once one starts?**

Dynamic workflows let a Claude Managed Agents agent write a program that runs many agents in phases, which the server executes in the background as a workflow run. The feature is in beta, so send the `managed-agents-2026-04-01` beta header. Switch it on by giving the agent's `multiagent` field this value:

```json
{"type": "multiagent_20261001", "workflows": {"type": "enabled"}}
```

Guidance on timing goes in the agent's system prompt: describe there when it should start a run, for example when a task involves reviewing hundreds of documents. For monitoring, watch the session's event stream, where `workflow_run.*` events let you follow each run.